**A stop reason that appears only after enabling Resumable Messages**

Turning on Resumable Messages (beta) for Claude Messages API requests adds a case to stop-reason handling that other requests do not need. The API may end such a request at or before its server timeout and return just the blocks that were complete, so the output counts as truncated. A handler whose default branch treats unrecognized values as complete responses would misread it. The value to add is `server_timeout`.